**If I disconnect a Claude Tag gateway, every token is dead on the spot, correct?**

Not quite. Removal stops Claude from using the gateway at once, but it doesn't invalidate tokens that were already issued. A token issued before the removal remains valid until it expires, and since tokens expire 10 minutes after they're issued, that happens within 10 minutes.

To disconnect, open the **Federated agent access** page under **Claude Tag** in admin settings and find the gateway's row in the **Gateways** table. Click **Remove**, then confirm with **Remove gateway**.